**From a single reply to a tool loop: one Python helper, two uses**

Both a one-off length limit and a recurring agent reminder rely on the same beta feature of the Claude Messages API, the turn-scoped system message, whose text reaches the model only until a later user message exists. It works wherever other mid-conversation system messages do, on the same models (`claude-opus-5-6` and `claude-sonnet-5-5` among them) and the same platforms.

```python
client = anthropic.Anthropic()

def one_turn(text):
    return {"role": "system", "clear_at": "next_user_message", "content": text}

messages = [
    {"role": "user", "content": "Summarize the open incidents."},
    one_turn("The reader is on call: keep this reply under 50 words."),
]

response = client.beta.messages.create(
    model="claude-opus-5-6",
    max_tokens=4096,
    messages=messages,
    betas=["mid-conversation-system-clear-at-2026-08-21"],
)
```

The instruction comes after the user turn, and the call goes through `client.beta.messages.create` with the header listed in `betas`.

The feature's main use is a per-turn reminder inside a tool loop. Once the `user` message holding a round's `tool_result` blocks has been appended, add a fresh copy for each round in which the model should read it:

```python
messages.append(one_turn("Request independent reads in one turn."))
```

A fresh copy is needed because the tool-result message has cleared the previous one. Frequency depends on the model: Claude Sonnet 5.5 might ignore a reminder attached to every tool result, so space them out there.

The helper only ever appends. Old reminders stay in `messages`, earlier history is identical across requests, and the prompt cache goes on matching when caching is enabled with `cache_control`. Keep that breakpoint off the reminder's own blocks and set it on the last block of the preceding user turn.